How many git commits and pull requests came through Claude Code's own commit and PR functionality? The Claude Code Analytics API answers with `commits_by_claude_code` and `pull_requests_by_claude_code`. For code volume, `lines_of_code.added` and `lines_of_code.removed` sum Claude Code's changes over every file. For activity, `num_sessions` counts the distinct sessions that the record's user or API key started. All five numbers sit inside each record's `core_metrics` object.